`--profile` and `ANTHROPIC_PROFILE` both select a profile (a named configuration file) but treat other variables differently. In the latest version of the `ant` CLI for Claude Platform, API requests that use a profile passed with `--profile` ignore `ANTHROPIC_API_KEY`, `ANTHROPIC_AUTH_TOKEN` and `ANTHROPIC_BASE_URL`. The Anthropic SDK's credential order works the other way for the variable: `ANTHROPIC_API_KEY` and `ANTHROPIC_AUTH_TOKEN` rank second, while `ANTHROPIC_PROFILE` ranks third and loses to either of them.